**`API Error: Repeated 529 Overloaded errors`**

`API Error: Repeated 529 Overloaded errors` means the API is temporarily at capacity across all users. By the time Claude Code displays it, the request has already been retried several times. A 529 is not your usage limit, and it doesn't count against your quota. On the Anthropic API the full message reads:

```text
API Error: Repeated 529 Overloaded errors. The API is at capacity — this is usually temporary. Try again in a moment. If it persists, check https://status.claude.com.
```